Fear of a one-way door has stalled the team behind a hiking-trail description app. Their prototype calls `api.anthropic.com` with an API key, production will run on Google Cloud, and nobody wants to choose a route to Claude that can't be changed.

The choice can be changed. You can move from Claude Models on Google Cloud (Google managed) to Claude Models on Google Cloud (Anthropic managed), or the opposite way. Each direction has its own steps, and you follow the ones for the offering you are moving to. The two differ in request format, SDK client and IAM roles.

The prototype itself uses neither offering yet. Calls made to `api.anthropic.com` with an API key from an existing Anthropic organization can be moved to the Anthropic managed offering, which uses the same request format as the Claude API and authenticates with Google Cloud credentials.